Each time an architect opens a project in a design review tool, the backend wants details on the 25 drawings tied to it. The backend already stores their IDs, but its workaround pages through every upload in the workspace and filters the results. The list endpoint of the Claude Files API can check a known set of files in one request. The backend passes the file IDs as `ids[]` query parameters, up to 100 of them, so 25 drawings fit in a single call.

An `ids[]` request follows its own rules. It can't be combined with `page` (the pagination cursor parameter) or `limit` (the page size parameter), so the developer drops both. The response is always a single page, with `next_page` set to `null`, so no paging loop is needed. An ID that doesn't resolve to a file in the workspace is left out of `data` without an error.